TLS errors caused by an organization's own certificate authority are resolved, with `sudo`, by placing the authority's file in `/usr/local/share/ca-certificates/` with a `.crt` extension and running `update-ca-certificates`. A different symptom, a scan that dies seconds after starting, calls for confirming that the account serves the models. For Foundry, that means confirming deployment in the resource named by `foundry_resource`. Both fixes are for the Claude Security GitHub Action.